Get Connector (`GET /v1/organizations/connectors/{connector_id}`), an endpoint of the Claude API's beta Connectors API, accepts two kinds of credential. The first is an Admin API key with either the `read:connectors` scope or the `read:org_audit` scope. The second is a Compliance Access Key with the `read:compliance_org_data` scope, and that scope is accepted only while the Compliance API is enabled. The Connectors API is limited to Claude Enterprise organizations and is unavailable to Claude Platform (Claude Console) organizations and to organizations with HIPAA readiness enabled.